**A connected server with nothing to offer**

Priya maintains an internal inventory service and has just wired it into Claude Code as a Model Context Protocol (MCP) server, an integration that gives Claude access to outside tools, databases, and APIs. The connection succeeds, yet Claude never calls any of her inventory operations. She has been adding print statements to her server to work out whether it publishes anything at all.

A faster check is built into Claude Code. Typing `/mcp` at the Claude Code prompt opens a panel that shows the tool count next to each connected server. The panel also flags any server that advertises the tools capability but exposes no tools. If Priya's server carries that flag, she knows it claims to offer tools while publishing none, and she can look at how her server exposes them.